An organization may want its users to keep asking Claude for slide decks and designs, such as wireframes, without brand and style templates (design systems) being involved. Claude Desktop on third-party (3P) supports that arrangement from version 19.9903.0 onward. The administrator leaves Design and Slides enabled and adds one more key, `artifactsDesignSystemsEnabled`, with the value `false`:

```json
{
  "artifactsEnabled": true,
  "artifactsDesignEnabled": true,
  "artifactsSlidesEnabled": true,
  "artifactsDesignSystemsEnabled": false
}
```